Handed two recommended bids out of hundreds, a construction supplier asks what happened to the rest. The grant-rfp-writer skill in Anthropic's Small Business plugin tells Claude to report the counts, because a filter is only trusted if the owner can see what it threw away. Its file `opportunity_sources.md` gives this example for DIBBS, the Defense Logistics Agency bid board:

```
DIBBS, Jul 24: 312 solicitations
  → 47 in your NAICS
  → 19 small-business set-aside
  → 11 within your size range
  → 4 with feasible deadlines
  → 2 recommended for full go/no-go review

Cut for deadline: 5 (all due within 3 days)
Cut for size: 8 (over USD 2M, above your bonding)
```

Near-misses are shown once a week, not daily. Repeated patterns in the cuts are strategic information: if bonding capacity is killing eight bids a week, the file calls that a business decision worth raising.